A product engineer starts a long, multi-agent job in a Claude Code cloud session before heading into a meeting. He worries that a restart will leave it stalled, or that picking it up again will repeat steps that were already done.

Claude Code 2.1.353 improved workflows on both counts. In cloud sessions and Remote Control sessions, a workflow can continue by itself after a restart. The changelog names only those two kinds of session for this automatic continuation.

The second fix concerns resuming. A resumed workflow no longer reruns agents that had finished out of order, so those agents' completed work is not done over when his job picks up.